**The `managed` block in Claude apps gateway**

The `managed` block of the Claude apps gateway configuration is where administrators deliver settings to Claude Code sessions that sign in through the gateway. It is needed because those sessions don't fetch the server-managed settings set in the claude.ai admin console. Two settings do not belong in the block: `forceLoginMethod` and `forceLoginOrgUUID`. Including them makes some signed-in sessions exit at startup, so administrators leave both out when moving their settings into `managed`.